**Maven user here. What goes in my `pom.xml` to call Claude Platform on AWS?**

Two dependencies, both under the group ID `com.anthropic`: `anthropic-java` and `anthropic-java-aws`. Here they are at version 3.27.0:

```xml
<dependency>
    <groupId>com.anthropic</groupId>
    <artifactId>anthropic-java</artifactId>
    <version>3.27.0</version>
</dependency>
<dependency>
    <groupId>com.anthropic</groupId>
    <artifactId>anthropic-java-aws</artifactId>
    <version>3.27.0</version>
</dependency>
```

Should you move to Gradle, the same pair looks like this:

```kotlin
implementation("com.anthropic:anthropic-java:3.27.0")
implementation("com.anthropic:anthropic-java-aws:3.27.0")
```

Declare both artifacts whichever build tool you use. In Java, the client for Claude Platform on AWS is `AwsBackend`. It is in beta, and it handles SigV4 signing, region-based base URL construction and the `anthropic-workspace-id` header.